**Decision Guide: Whether and Where to Use Prompt Caching with Claude on Amazon Bedrock**

Prompt caching saves the computational work Claude does on a request so that follow-up requests can reuse it. The developer chooses what to cache by placing a cache point, written `{"cachePoint": {"type": "default"}}`, after the content in question. Three questions guide the choice.

**Is the same content sent more than once?** Caching lowers the cost and raises the speed of subsequent requests only when content repeats. If every request is entirely different, there is nothing to reuse.

**Do the repeats come close together?** Claude Academy's course Claude with Amazon Bedrock describes a cache that lasts only 5 minutes. A burst of related requests suits it well. Content that is resent only after a long gap is a poor fit.

**Which part of the request repeats?**

- *The system prompt or the tool definitions.* Consider these first. Both accept cache points, and both tend to stay the same between requests, which makes them the most common and the most valuable things to cache.
- *A long prompt in a user message.* Place the cache point in that message, after the text.
- *A conversation history.* A cache point can span several messages, including Claude's own assistant messages. With a user message, an assistant response and a second user message that ends in a cache point, the work for the entire thread is cached and available for reuse.

An application whose user messages differ every time can still benefit, provided that it sends the same system prompt or tool list with each request.